`echo $message->content;` did not print the greeting-card verse that a developer of a PHP print-on-demand shop expected from Claude. He wants just the words of the reply.

In the Anthropic PHP SDK, the `content` of a message returned by `$client->messages->create(...)` is a list of blocks, and the words live in a block of the class `\Anthropic\Messages\TextBlock`. The pattern is to search the list for such a block and read its `text` property:

```php
use Anthropic\Messages\Model;

$client = new Client();

$message = $client->messages->create(
    maxTokens: 1024,
    messages: [['role' => 'user', 'content' => 'Write a birthday card verse']],
    model: Model::CLAUDE_OPUS_5_6,
);

$textBlock = array_find($message->content, static fn ($block): bool => $block instanceof \Anthropic\Messages\TextBlock);
echo $textBlock?->text;
```

The `instanceof` test selects by type instead of position. The null-safe operator `?->` covers the case in which the search finds no text block.